You aren't limited to the `claude mcp` CLI commands when connecting Claude Code to MCP (Model Context Protocol) servers, the servers that supply external tools such as database queries or browser control. All Claude Code surfaces support the connection, including VS Code and cloud sessions. In the Claude Code desktop app, you add a server through the Connectors UI.